Length limits for in-app cloud provider sign-in settings differ by Claude Code version. Before 2.1.345, a client ID can have at most 128 characters, and all scopes together at most 512. From 2.1.345, the client ID can have up to 512 characters, and so can each scope. A value that is too long, absent or unusable makes Claude Code refuse every prompt until the admin fixes it on the Enterprise Admin Console **Connection** page. The settings at fault are listed after the colon in the message `one of these is missing, too long, or can't be used`.